**I assumed Microsoft Foundry is Microsoft Foundry, so Claude Opus 5.6 gets fallback credit on either hosting option. A colleague says otherwise. Who's right?**

Your colleague is. Fallback credit, the Messages API beta that lowers the cost of retrying a refused request on another model, has a different model list for each Foundry offering.

Microsoft Foundry (hosted on Anthropic) lists ten models: Claude Fable 5.2, 5.1 and 5, Claude Mythos 5.2 and 5.1, Claude Opus 5.6, 5.5 and 5, and Claude Sonnet 5.6 and 5.5.

Microsoft Foundry (hosted on Azure) lists only Claude Opus 5.5, Claude Opus 5, Claude Sonnet 5.6 and Claude Sonnet 5.5. Claude Opus 5.6 is missing from the Azure-hosted list, and so is every Claude Fable and Claude Mythos model.